A platform engineer at a logistics company had built an internal automation tool on the Agent SDK and had set `settingSources` so that it skipped the user, project, and local settings files. She wanted the tool to behave predictably, but she worried that it would now also escape the company's deny rules.

It doesn't. Managed settings are the Claude Code settings an organization deploys to every developer's machine, and Agent SDK sessions load them even when `settingSources` leaves out the user, project, and local files. On a developer's machine, the same holds for the other ways of running Claude Code: the terminal, the VS Code extension, the JetBrains extension, and the Code tab of the desktop app all read every managed settings source. An administrator therefore doesn't need a separate policy for each editor or for SDK-based tools on that machine.